**Logging a Claude response that contains thinking, text and tool calls**

Different kinds of content in a Claude response keep their data in different attributes. Reasoning is in `thinking`, the words meant for the user are in `text`, and a tool request uses `name` and `input`. A logging loop written with the Anthropic Python SDK for a model such as Claude Sonnet 5.5 must therefore find out what kind of block it holds before reading from it. The attribute that answers this is `block.type`.

```python
for block in response.content:
    if block.type == "thinking":
        print(f"Thinking content preview: {block.thinking[:100]}...")
    elif block.type == "text":
        print(f"Text content preview: {block.text[:100]}...")
    elif block.type == "tool_use":
        print(f"Tool: {block.name}")
        print(f"Tool input preview: {str(block.input)[:100]}")
```